A nurse finishing a long shift realises she has nothing for her neighbour's birthday that evening and no time to walk around shops. She already has Claude open on her phone and wonders whether it can help her get something brought to her door.

One option is Glovo, which has a listing in the Claude marketplace on claude.com, under plugins. The listing carries the tagline "Anything delivered in minutes" and an "Add to Claude" button, which opens in a new tab. According to the listing, Glovo in Claude helps users find anything they need in their city and get it delivered wherever they are in just minutes. That claim covers both halves of her problem: locating an item nearby and having it delivered. To get started, she visits the Glovo page at claude.com/marketplace/plugins/glovo and selects "Add to Claude".